The `ads-conversion-event-qa` skill, part of Automations.app's Ads Reporting & Optimization plugin in the Claude marketplace, gives Claude two instructions. The first is to map the business milestone to the exact platform event and first-party event. The second is to distinguish four things from one another: initiation, successful completion, test traffic and unique conversion.